**Who picks up after a server-side tool pauses?**

*An older tutorial left me believing that Python code always has to restart things when the Claude API returns `pause_turn`. I'm on the tool runner. Still true?*

That depends on your installed SDK version. `pause_turn` is the stop reason returned when a server-side tool hits its iteration limit. Starting with `anthropic` 1.1.0, the Python tool runner (`client.beta.messages.tool_runner`, beta) resumes such turns by itself. Don't count on that in earlier releases.

The automatic resume belongs to the runner. A manual loop around `client.messages.stream()` still handles the pause on its own by appending the assistant turn and re-sending. If you mirror the runner's history, treat `pause_turn` as a continuing turn, and note that it has no `tool_result` turn to record.